**Q: I remember Anthropic's social media moderation example having five or six categories, like hate and violence. Was that all of them?**

It has more than that. The Python list `unsafe_categories` in Anthropic's example of moderating a social media platform with Claude contains twelve strings:

```python
unsafe_categories = [
    "Child Exploitation",
    "Conspiracy Theories",
    "Hate",
    "Indiscriminate Weapons",
    "Intellectual Property",
    "Non-Violent Crimes",
    "Privacy",
    "Self-Harm",
    "Sex Crimes",
    "Sexual Content",
    "Specialized Advice",
    "Violent Crimes",
]
```

Crime appears three times, split into non-violent, sex and violent crimes, and "Sex Crimes" is listed apart from "Sexual Content". These twelve illustrate what one social media platform might arrive at after reviewing its sample posts, and you can customize the list to fit your own application.